When a support team needs a reply to send to a customer, Claude's Customer Support plugin can draft one. Its drafts are professional responses fitted to both the situation and the channel. Within the plugin, which appears in the Claude marketplace, the command for writing these customer-facing replies is `/draft-response`.

```
/draft-response
```